# Worked example: one finding before and after a fix

This example follows a single entry in the `findings` array of Claude Code's `ReportFindings` tool (Claude Code v2.1.196 or later), the tool that reports code-review findings as structured data. The shapes are those of the TypeScript Agent SDK's `ReportFindingsInput`.

**Step 1: an inline-only review.** The finding needs `file` (repo-relative), `summary` (the defect) and `failure_scenario` (the specific inputs and state behind the wrong result or crash). The 1-indexed `line` is optional. No verify pass ran, so there is no `verdict`.

```typescript
const finding = {
  file: "src/pager.ts",
  line: 17,
  summary: "Page count is rounded down, dropping the last partial page",
  failure_scenario: "With 25 rows and a page size of 10, rows 21 to 25 never appear",
};
```

**Step 2: optional labels.** Three more fields describe the finding, each with its own minimum Claude Code version. `category` (v2.1.199) is a short kebab-case slug like `correctness` or `test-coverage`. `short_summary` (v2.1.212) is a compact-display label capped at 60 characters. `severity` (v2.1.328) is `"important"`, `"pre_existing"` or `"nit"`.

```typescript
const labelled = {
  ...finding,
  category: "correctness",
  short_summary: "Last partial page dropped",
  severity: "important",
};
```

**Step 3: a review with a verify pass.** Had a verify pass run, the finding would include `verdict`, either `"CONFIRMED"` or `"PLAUSIBLE"`.

**Step 4: re-reporting after fixes.** Only at this stage does `outcome` appear, with the value `"fixed"`, `"skipped"` or `"no_change_needed"`.

```typescript
const reReported = { ...labelled, verdict: "CONFIRMED", outcome: "fixed" };
```